**`fallbacks` entries can carry settings**

Each entry of the `fallbacks` list in server-side fallback (Claude Messages API, beta) describes one retry attempt after a refusal. Its basic form names the model:

```python
fallbacks=[{"model": "claude-opus-5"}]
```

An entry isn't limited to the model, though. It can also change settings for its own attempt, and `max_tokens` is one such setting. The list holds up to three entries, and the request sends the `server-side-fallback-2026-07-01` beta.